**Claude Opus 4.6 agent: how to get thinking between tool calls?**

*Terse version: `claude-opus-4-6`, extended thinking, tools. What setting?*

Use adaptive thinking. Claude Opus 4.6 is a supported model for extended thinking, the deprecated fixed-budget setting built on `budget_tokens`, so a request with a budget is valid there. The usual route to thinking after tool results under extended thinking, the `interleaved-thinking-2025-05-14` beta, is closed on this model, because Claude Opus 4.6 ignores that beta.

Adding the beta to the request therefore changes nothing for Claude Opus 4.6. On the Claude API, switch `thinking.type` from `enabled` to `adaptive` when you want Claude Opus 4.6 to think once tool results come back.